**Design note: the deletion rules of Claude Enterprise custom data retention**

An administrator planning retention periods on a Claude Enterprise plan needs to know what is removed, which setting prevails and at what hour removal happens. A retention period here is the custom length of time for which Claude stores chat or project data after the last observed activity.

**Scope**

| Item reaching the end of its period | What is deleted |
|---|---|
| Chat | The chat, including a chat within a project, and any artifacts in it |
| Project | The project, along with any chats and artifacts in it |

In both rows, contents go with their container. An artifact is deleted with its chat, and the chats in a project are deleted with the project.

**Precedence**

A chat inside a project appears in both rows of the table, so the ranking of the two settings matters. Custom retention periods set for projects supersede the custom periods for any chats. The project period therefore deserves attention even in a plan that is mainly about conversations.

**Schedule**

Data that reaches the end of its period is deleted at midnight UTC on the scheduled day. Take a conversation with a 30-day period whose last message was sent on March 1 at 3PM UTC: its deletion occurs on March 31 at midnight UTC. Teams in other time zones can convert midnight UTC to find the local hour. Deleted data cannot be recovered.